Span nesting and header injection are the two techniques for connecting Claude API spans to your own OpenTelemetry traces. Nesting applies when you use the Anthropic SDK: you make the SDK call while one of your own spans is open, for example inside a Python `with tracer.start_as_current_span(...)` block. Injection applies when the SDK is absent, as with raw HTTP or another client. There you put the active span's trace context into the request headers yourself, which in Python is `TraceContextTextMapPropagator().inject(headers)`.